# Choosing a scope for a Plugins API key

Four scopes give a key access to the Plugins API, which is available to Claude Enterprise organizations only (and not to those with HIPAA readiness enabled). The right one depends on what the integration does.

**It looks up plugins or checks marketplaces.** Choose `read:plugins`. It opens every `GET` endpoint, including downloads of plugin archives, and it allows marketplace validation, which checks marketplace content before it is connected.

**It changes things.** Choose `write:plugins`, which covers every `POST` and `DELETE` endpoint. With it, a key can create a plugin, create a version, change the served version, delete a plugin, set or remove installation settings, set a marketplace's default, and validate a marketplace. Reads are not included.

**It both changes and reads.** Put `read:plugins` and `write:plugins` on the same key, since a key may carry several scopes. A pipeline that uploads a plugin and then fetches it back is the typical case.

**It is a security-audit integration.** The `read:org_audit` scope is read-only and wider than plugins. Beyond all Plugins API `GET` endpoints and archive downloads, it reaches the read endpoints of User management and the Compliance API. It cannot write, and it cannot validate a marketplace.

**It already holds a Compliance Access Key.** The `read:compliance_org_data` scope is the Compliance API's scope for effective settings and for organization metadata: names, types, roles and groups. As long as the Compliance API is on, it also grants every Plugins API `GET` endpoint, so no second key is needed to read plugins. Writes and marketplace validation are excluded.

Marketplace validation narrows the choice quickly: of the four scopes, only `read:plugins` and `write:plugins` permit it.